A subtitle-translation studio's codebase sets fixed reasoning budgets for Claude Sonnet 4.6 in more files than anyone remembers. The developer wants a list of what will break first, and help with the edits after that.

The `/claude-api` command handles both jobs for a move from extended thinking (`budget_tokens`, deprecated on Claude Sonnet 4.6) to adaptive thinking. This prompt previews the impact and tells Claude to leave the code alone:

```text
/claude-api check what moving off extended thinking changes in this project, as https://platform.claude.com/docs/en/build-with-claude/extended-thinking/migration describes. Don't edit code.
```

This one performs the migration on the existing project:

```text
/claude-api migrate from extended thinking to adaptive thinking in this project, as https://platform.claude.com/docs/en/build-with-claude/extended-thinking/migration describes
```

Each prompt carries the migration page's URL. After the edits, test on a sample of real subtitle requests before moving traffic.